**Q: I'm building an MCP server with a paid subscription tier, and I'd love to take payment right there in the conversation. Could I collect the payment details with an ordinary elicitation form?**

An ordinary form is the wrong tool for that. Form elicitation in the Model Context Protocol is in-band, so what the user enters passes through the MCP client. Financial transactions require PCI compliance and secure payment processing, and in-band data collection cannot achieve those.

Payment and subscription flows are one of the reasons that SEP-1036, the MCP proposal created on 2025-07-22, gave for adding URL mode elicitation. In that mode your server directs the user to a trusted URL in their browser, and the payment interaction happens out of band without exposing sensitive data to the client. SEP-1036 is preserved as accepted, so the current MCP specification governs your implementation.